`characters/` and `tools/` are the two folders that sit outside `src/` in the project layout of Anthropic's claude-desktop-buddy repository, home of the example ESP32 desk pet. `characters/` contains example GIF character packs, each a folder with a `manifest.json` and 96px-wide GIFs; `characters/bufo/` is a working example. `tools/` contains generators and converters, among them `tools/prep_character.py` and `tools/flash_character.py`.

```
characters/      — example GIF character packs
tools/           — generators and converters
```